A single warning sign is enough to halt an earnings update once materials are gathered. Several concern dates: a release older than 90 days, an inability to state its exact date, a call transcript dated differently from the release, or documents covering different quarters, such as a Q3 release with a Q2 transcript. The others concern method: not searching for or accessing the materials, relying on memory or training data, or taking the first result with its date unverified. Claude is given these stop conditions as red flags in Step 2 of the earnings-analysis skill, in Anthropic's financial-services GitHub repository.